Ingrid is debugging a market-research agent in Go. She called `runner.AddTools(exportTool)` after one of Claude's messages, yet the very next request carried no mention of the new tool. That message had stopped with `pause_turn`.

This is expected in the Anthropic Go SDK's tool runner with the `inline-tools-2026-09-15` beta. A `pause_turn` message marks a paused turn, and the runner sends it back unchanged so that the API resumes the turn. The API does not take a tool change directly after a paused turn, so her pending change goes out one request later. Pending changes also wait if the runner starts by resuming a stopped turn.

Compaction, which replaces the history with a summary under the `compact-2026-09-04` beta, does not lose them: a compaction requested with `CompactBeforeNextTurn` carries pending tool changes. The exception is a compaction that follows the final message.